`filename` on file and project document activities, and `title` alongside it, are empty in the Claude Compliance API Activity Feed. As of September 24, 2026, both fields on activities about a file, project document or artifact are always `null`, an empty string or omitted, and this includes activities recorded earlier. The name or title comes from the matching metadata endpoint: send it the activity's `claude_file_*`, `claude_proj_doc_*` or `claude_artifact_version_*` ID with a Compliance Access Key that has `read:compliance_user_data`. No lookup is possible once the item is deleted, or when the activity lacks such an ID.